**Q: I'm planning to extend a claude-for-legal cookbook so that one of the workers spins up its own helpers. Nested delegation is fine, isn't it?**

No. The anthropics/claude-for-legal repository notes that `callable_agents`, the field for multi-agent delegation, is a research preview that supports one delegation level. An orchestrator can call workers, but workers cannot call further subagents. In a manifest, a worker is declared by pointing at its YAML file:

```yaml
callable_agents: [{manifest: ./subagents/x.yaml}]
```

The deploy script resolves that convention to:

```yaml
callable_agents: [{type: agent, id: <created-id>, version: latest}]
```

Any helper you add has to be called by the orchestrator and not by another worker.